**Q: We do have a billing account in Claude for Government, so why does the tenant Readiness page still show "Fund the billing account" as not done? And where do I add money?**

Having an account isn't enough for that check. **Fund the billing account**, a tenant-level check in the tenant admin portal, stays unfinished as long as no billing account both has a positive balance and is linked to an active organization. So either the balance isn't above zero, or the funded account isn't tied to an active organization. As for adding money, a tenant administrator doesn't clear this step alone: funding is something you arrange with Anthropic, so get in touch with your Anthropic representative.